To control which network resources an agent's sandboxed Bash commands can reach in the Python Agent SDK, turn the sandbox on with `"enabled": True` and add a `network` entry next to it in `SandboxSettings`. The dictionary under that key has the type `SandboxNetworkConfig`. Do not expect it to limit pages fetched with the WebFetch tool: that tool follows permission rules, and the sandbox network settings leave it unrestricted.

```python
sandbox_settings = {
    "enabled": True,
    "network": {"deniedDomains": ["example.org"]},
}
```